**Q: We've used Zoom webhooks before, but now we want events with lower latency. The Zoom plugin has a separate skill for WebSocket delivery, doesn't it?**

It does. The `zoom-general` skill in the partner-built Zoom plugin (Anthropic's knowledge-work-plugins repository) splits Zoom event notifications by how they are delivered. Receiving them by HTTP push routes to `zoom-webhooks`, while receiving them over WebSocket, the option it labels low-latency, routes to `zoom-websockets`. For your case, that points to `zoom-websockets`.

Authentication has a skill of its own. Implementing OAuth authentication routes to `zoom-oauth`, which the skill's "Choose Your Path" table lists as covering all grant types.